**Worked example: reading four self-test outcomes for preserved thinking**

A team runs an agent on Claude Fable 5.2 through the Claude API. This model has preserved thinking: a replayed `thinking` block stays valid only if the conversation before it is unchanged. They test the check with the Python probe:

```text
python3 shared/preserved-thinking-migration/drop_block_probe.py --self-test --model <the target model id> --yes
```

The probe sends the `thinking-binding-controls-2026-08-01` beta and replays one minted block twice, once honestly and once with the first user message edited. These are the results that the team prepares for.

| Replay | Result | Reading |
|---|---|---|
| Honest | `input_transformations: []` | Expected |
| Honest | A dropped block | The history is being altered in transit |
| Edited | One `thinking_dropped` entry | Expected |
| Edited | No drop | `NOT WIRED`, exit 1 |

For the third row they verify two details: the entry has `reason: "prefix_binding_mismatch"`, and the Claude API's diagnosis header shows `pattern=first_message_rewritten`. Repeating the command with `--mode error` should turn this row into a 400.

Suppose the second row appears. The probe changed nothing in that request, so the suspects are whatever sits in its path, such as a serializer, an SDK middleware or a proxy. The team halts and logs it as finding number one.

Suppose the fourth row appears. The check was inactive for the request, and the team halts here too, since numbers collected in that state would carry no information.